Prospector, as described by the account-research skill of the Common Room plugin in Anthropic's knowledge-work-plugins repository, is the Common Room data that Claude consults for companies outside the user's workspace. The skill states two properties of it. First, Prospector holds only companies that are not in the workspace. Second, reading from Prospector adds nothing to the workspace, so a lookup leaves the user's records as they were.